`AsyncAnthropic`, the async client in the Anthropic Python SDK, accepts only async middleware. Middleware is code that runs before a request is sent and after its response arrives. For this client, declare the function with `async def`, forward the request with `await call_next(request)`, and annotate it with the `AsyncCallNext` and `AsyncAPIResponse` types.

```python
async def logging_middleware(request, call_next):
    response = await call_next(request)
    return response
```